The coordinator of a home-care agency fields calls and messages day and night, and each patient's case differs enough that a stock reply often misses. Zingage is an AI agent platform built for 24/7 automated operations at home-care agencies. Anthropic's guide "The Founder's Playbook: Building an AI-Native Startup" describes two ways it relies on Claude. It uses Claude's structured tool calling to orchestrate across an EMR (electronic medical record system) and multiple communication channels while safeguarding PHI (protected health information). It also uses Claude's contextual reasoning to build agents that can give nuanced, patient-tailored outcomes instead of pattern-matching to the most common response.